**Message queueing in Claude Code**

Message queueing in Claude Code takes effect when you type a message and press `Enter` while Claude is working. The message is queued and the current turn is not interrupted. Queued entries stay listed in the conversation until Claude Code sends them. The same method queues `!` shell commands and most commands. The exception is the set of commands, `/status` among them, that Claude Code runs as soon as you send them.